**Cache control milestones in the Anthropic TypeScript SDK**

1-hour TTL cache control, where TTL stands for time to live, became generally available in the Anthropic TypeScript SDK with version 0.60.0 on 2025-08-13. Top-level cache control, also called automatic caching, came about six months later. It was added in version 0.78.0, which was released on 2026-02-19.